Lucia tests accessibility for a retail company. She keeps one terminal window open for NVDA work and restarts Claude Code in it many times a day. Typing the same extra option at every launch has become tedious, and she sometimes forgets it.

An environment variable fixes that. Setting `CLAUDE_AX_SCREEN_READER` to `1` turns on Claude Code's screen reader mode, its plain, linear text interface, for all sessions started from that shell.

In PowerShell:

```powershell
$env:CLAUDE_AX_SCREEN_READER = "1"
```

In Bash or Zsh:

```bash
export CLAUDE_AX_SCREEN_READER=1
```

Claude Code then prints `[Screen Reader Mode: on via env]` as its first line. The variable covers only the shell where Lucia set it. To keep it for future shells, she adds the same line to her shell profile.